**Declaring repeatable calls and outside access on a custom tool**

Some custom tools can be called a second time with identical arguments without causing any further effect. In the Claude Agent SDK, that property is declared with the annotation `idempotentHint`, which is `false` until you change it. A separate question is whether the tool touches systems beyond your own process, as a weather tool calling an external API does. The annotation covering that is `openWorldHint`, and it starts out as `true`. Neither hint constrains the handler.

```python
# keyword argument of the @tool decorator
annotations=ToolAnnotations(idempotentHint=True, openWorldHint=True)
```